An admin who expects key revocation to lock everything on Claude Enterprise should check when the content was indexed. Whatever entered the search index before the key took effect is still held under Anthropic's key, so revocation has no locking effect on it. That state lasts until the content gets an update or is deleted. Data written in the same earlier period also sits outside the organization's customer-managed encryption key (CMEK).